Prompt text in the commerce-agents reference agents divides into a part that never changes during a deployment and a part that changes per request. The changing part sits inside the role's data fence: a shopping agent gets preferences, memory facts, cart, page, account block and time, while a merchant agent gets store context, memory facts and time, with backend context blocks capped in size separately. The fixed part holds identity, the most-turns rules, the fence notice and the skill index. Each role's `prompt.py` produces them with `build_dynamic_context(...)` and `build_static_system(config, skills)` respectively.